An open-ended drafting tool and a video generator are both examples of promptable offerings on Claude Platform, which classifies products built on Claude as promptable or non-promptable by what end customers can do. The drafting tool lets end customers request a document and then direct edits to any part of it, returning text on any subject they steer it to. The video generator lets end customers describe any scene and returns a video of whatever they described.